Prompt text bound for a Claude Managed Agents session sits two levels deep when sent from the PHP SDK (beta namespace). The string goes into a text block, the block goes into a `content` list, and that list belongs to an event array. The event's own `type` key tells the session what kind of event it is; for something the user says, the value is `user.message`. Open the session's event stream before sending, since it delivers only later events.

```php
$client->beta->sessions->events->send(
    $session->id,
    events: [
        [
            'type' => 'user.message',
            'content' => [['type' => 'text', 'text' => 'Add tests for the parser']],
        ],
    ],
);
```